# Decision guide: which MCP Apps workstream covers your topic?

The MCP Apps Working Group maintains the official extension for interactive user interfaces over the Model Context Protocol (MCP). It first met on 2025-12-17. Its initial charter, dated 2026-05-21, lists headline workstreams, each with a status and one or more champions identified by GitHub handle. The statuses below are the ones that the charter gives.

**Your topic is protocol alignment, capability negotiation, versioning, or upkeep of the `@modelcontextprotocol/ext-apps` SDK.** This is specification and SDK evolution. It is In Progress, and @idosal, @liady and @ochafik champion it.

**You see views multiplying across tools and servers.** The view sprawl workstream addresses this through reusable and independent views. It is In Progress under @mstoiber-oai, @idosal and @liady.

**You care about sandboxing or permissions.** @idosal champions the In Progress effort to formalize the security model and extend both of those mechanisms.

**You are interested in app tools.** The app tools interaction model, which follows the WebMCP approach, is listed as an experiment. It is In Progress, with @ochafik as champion.

**You need dynamic resource content, or your host is not HTML-based.** This item has Draft status only. Its champions are @liady and @idosal.

None of these items has a target date in the charter. For the current state of any of them, check the issue tracker and pull requests of the modelcontextprotocol/ext-apps repository on GitHub, where the group tracks its live work.